**Claude Code v2.1.352 and the first Agent Proxy key**

Claude Code v2.1.352 is the minimum version that every runner in a self-hosted environment needs before the environment's first Agent Proxy key is issued. The rule covers runners that won't use the self-hosted Agent Proxy (public beta) as well as those that will. After the environment has a key, a runner that started with an outdated Claude Code can fail new sessions with `Required update to continue`. Sessions that are already running can fail as well.